**I set `disableBrowserExternalNavigation` to "true" and nothing changed in the Claude Code desktop app**

*External sites still open in the Browser pane. I wrote `"disableBrowserExternalNavigation": "true"` in our managed settings. What's wrong?*

The quotation marks are the problem. You supplied a string, and the Claude Code desktop app acts only on the JSON Boolean `true`. Your `managed-settings.json` should read:

```json
{
  "disableBrowserExternalNavigation": true
}
```

With `false`, external browsing stays available. Any value apart from those two is ignored, and when the value isn't a Boolean at all, like your string `"true"` or the number `1`, the app also writes a warning to its log. Once the unquoted `true` is in place, external browsing in the Browser pane is off for people and for Claude.